The Idira Secure AI Agents plugin by Palo Alto Networks, which links Claude to MCP servers and databases, applies three steps to every request, according to its listing in the Claude marketplace. The request is tied to both the signed-in user and the agent. It is checked against a deny-by-default policy that goes down to the individual tool. It is also recorded in the audit log.